To find how each session ended, a software agency's handoff-notes tool asks for Claude Code messages newest first and reads only the top few. For one giant migration session, the request fails with a 400 saying the page is too large to read.

On the Compliance API's local session messages endpoint (Claude Enterprise, sessions on users' machines), that `order=desc` request should not be retried. Switch to the default oldest-first order and begin at the first page by sending neither `order` nor `page`:

```bash
curl --fail-with-body -sS \
  "https://api.anthropic.com/v1/compliance/apps/sessions/local/clls_01HxKpLmNoPqRsTuVwXyZaBc/messages" \
  -H "x-api-key: $ANTHROPIC_COMPLIANCE_ACCESS_KEY" \
  -H "anthropic-version: 2026-10-21"
```

Set the HTTP client's request timeout to at least 5 minutes, and follow `next_page` until it is `null` to reach the ending. An oldest-first page can still return the same 400, so the tool needs a path for that case too.